No credential has to be written into Python code that calls the Claude Admin API with an Admin API key. A Console Admin API key, which starts with `sk-ant-admin...` and can be provisioned only by organization members with the admin role, goes into the environment as `ANTHROPIC_API_KEY`, where the Python SDK's default client reads it. Organization-management methods are then reached through `client.organization`, and the one that reports the organization's name and ID is `retrieve()`.

```python
client = anthropic.Anthropic()  # reads ANTHROPIC_API_KEY

org = client.organization.retrieve()
print(f"{org.name}: {org.id}")
```